`getSessionInfo()` and `getMyself()` are the two Zoom Video SDK calls that the Zoom plugin's Windows screen share example uses to recognize the local user's own share. The first returns the session, the second returns the local user, and that user is compared with the one who is sharing. When they match, the Start handler returns without subscribing, because the app is the one sending that share.

```cpp
IZoomVideoSDKSession* session = sdk_->getSessionInfo();
IZoomVideoSDKUser* myself = session ? session->getMyself() : nullptr;
bool isMyShare = (pUser == myself);
```